**The `org:admin` OAuth access token for federation rule workspace endpoints (Claude API)**

An OAuth access token with the `org:admin` scope is the credential required by the Claude API's three federation rule workspace endpoints: Add Federation Rule Workspace, List Federation Rule Workspaces and Remove Federation Rule Workspace. The token comes from one of two places. The first is this command:

```bash
ant auth login --scope org:admin
```

The second is a workload identity federation rule. An Admin API key cannot be used in place of the token.